**I'm new to the commerce-builder plugin. Once `/review-commerce-agent` finishes converting one row, what happens before it moves on to the next?**

Three things follow each converted row of the conversion table, the table comparing your agent with the anthropics/commerce-agents reference. First, the eval suite runs. Second, turn two of a conversation shows cache reads, and the plugin's commerce-prompt-caching skill says where to find them. Third, the decision record is updated. That record is the section of your project's `CLAUDE.md` under this heading:

```
## Commerce agent decision record
```

The command sets these three steps after every row, so they repeat for each row you picked.